**MCP roots (deprecated)**

Roots is a client feature of the Model Context Protocol (MCP) that is deprecated as of protocol version `2026-07-28`. New implementations should not build on it. Instead, they should pass directories or files in one of three ways: through tool parameters, through resource URIs, or through server configuration. Tools are the executable functions an MCP server exposes, and resources are its data sources.